A user who uploads a selfie, lifestyle photo or portrait as an avatar, and wants the scene kept in the same setting, should get an altered version of that photo rather than a newly composed picture. Claude is instructed to word its request to the image-edit model accordingly: modify the existing image, don't build a new frame. That instruction comes from the rule titled "Edit the avatar, don't regenerate it", part of the QuickDesign skill in the quickdesign plugin of anthropics/claude-plugins-community on GitHub.